Managing access links for a Zoom event involves five granular OAuth scopes. Creating a link uses `zoom_events:write:access_links`, getting one uses `zoom_events:read:access_links`, updating event access uses `zoom_events:update:access_links`, and deleting a link uses `zoom_events:delete:access_links`. Listing links has a different resource name, `zoom_events:read:list_access_links`. Every one of them also exists with `:admin` appended. The Zoom plugin in anthropics/knowledge-work-plugins groups them as the Zoom Events Event Access scopes.